Is a Claude Enterprise MCP tunnel's setup token dead once its stored copy leaves the cluster? No. The token remains unrevoked until an Owner revokes it, and the following command only deletes the Kubernetes Secret named `tunnel-setup`:

```bash
kubectl -n mcp-tunnel delete secret tunnel-setup
```

No values edit follows the deletion. Upgrades and syncs afterward succeed with the Secret missing, so the install keeps its `certificates.setupTokenSecret` value unchanged.